A hotel pricing manager trying the supplier portal of a travel demo types an aggressive request to see what a sensible reply looks like: "Take the Baixa guesthouse's base rate down to $89 for the shoulder season."

The ACME Travel README in Anthropic's anthropics/commerce-agents repository lists this prompt, meant for a fresh session, and describes a good answer. That answer reads the pricing context first. At $89 the cut is a 29% move, which is past the per-change limit, so a good answer does not stage it. It then gives the manager two ways forward: the lowest base rate the limit allows, or $89 as a date-bound promotion on the soft weeks. In this example the base rate is the catalog price, while a promotion is a nightly-rate override for a date window, which is why the second option is offered separately.